**Q: So if the triage-nda skill marks an NDA GREEN, its routing sends it to signature without a counsel review step. Have I got that right?**

That is how the routing works. In the `triage-nda` skill of Anthropic's legal plugin (knowledge-work-plugins repository), GREEN is the standard approval classification. A GREEN NDA is approved via standard delegation of authority and proceeds to signature, with no counsel review required. One caveat applies to every result, including GREEN: the skill states that it assists with legal workflows but does not provide legal advice, and that all of its analysis should be reviewed by qualified legal professionals before being relied upon.